The onboarding scripts used by cwc-makers, Anthropic's Claude Code plugin for the Code-with-Claude Makers Cardputer kit, obtain two dependencies in different ways. They auto-install `esptool` on first run. `pyserial` arrives by another route: it is vendored, meaning a copy is included, in the upstream `moremas/build-with-claude` repository that `/maker-setup` clones.